**A safety script that can't catch one kind of mistake**

The infrastructure lead at a ferry operator trusts her deploy wrapper: it applies a change, watches the new pods, and raises an alarm if they fail. Next she plans to edit the list of destinations that the company's Claude Enterprise MCP tunnel may reach from its Kubernetes cluster.

Her wrapper gives no protection for that edit. The egress policy, which governs outbound connections, and every other `networkPolicy` value apply to the pods that are already running, and they apply immediately. A wrong egress rule cuts those pods' connections before a check such as this one runs:

```bash
kubectl -n mcp-tunnel rollout status deployment/mcp-tunnel
```

The review has to come first. She checks the egress or `networkPolicy` change before applying it, instead of relying on the rollout checks to reveal the error afterward.